A city's recycling chatbot puts the same long sorting rulebook in front of every resident's question and counts on the Claude API prompt cache to reuse it. This morning the developer changed only how Claude Sonnet 4.6 is told to reason, and the very next call found nothing in the cache, even though the rulebook text was identical.

This is normal. The edit moved the bot from extended thinking, `thinking={"type": "enabled", "budget_tokens": 10000}` in Python, to adaptive thinking, `thinking={"type": "adaptive"}` with `output_config={"effort": "high"}`. Thinking settings are part of the cached prompt, so the first request that carries the new ones misses the cache. The developer has no bug to fix and no reason to touch the rulebook. Rolling back to the budget on Claude Sonnet 4.6 or Claude Opus 4.6 has the same effect: the next request misses too.